A law student comparing unusual state responses to AI wants two examples: one about mental health services and one about whether software can count as a person. The AI Governance Currency Watch, a reference file in Anthropic's AI Governance plugin (anthropics/claude-for-legal), lists both with status as of May 2026.

According to the file, Maine's LD 2082 was signed on April 13, 2026 and prohibits AI-delivered therapy without a licensed professional. Tennessee's SB 837 provides that "person" in the Tennessee Code does not include AI. The file treats state AI laws as an area likely to have moved, so the student should verify each entry before citing it, using the sources it names: the Maine Legislature for LD 2082 and the Tennessee Legislature for SB 837.